The operations head at a mid-sized wealth management firm has three advisors asking to use Anthropic's AI offering for their profession, and she wants to put an hour on the calendar where her team can hear the security side explained. Anthropic scheduled a session for exactly this audience: a webinar titled "Claude for Financial Advisors: Your Cowork Security and Compliance Questions, Answered," set for October 20, 2026 at 9:00 AM PT. It was aimed at wealth management firms whose advisors want to use Claude for Financial Advisors. The title names Cowork because that is what a firm turns on and connects to its CRM, custodian and portfolio systems. The time was listed in Pacific Time, so her colleagues in other time zones would need to convert it.